A travel-planning app starts an agent session for each trip. Its trip screen is getting two buttons, one labeled Archive and one labeled Delete, and the developer wonders whether both have to map onto a single cleanup call with a home-made flag in the app's database.

They do not. Claude Managed Agents provides a separate call for each operation in the Python SDK, both under `client.beta.sessions` and both taking the session's ID as `session_id`:

```python
# Delete a session
client.beta.sessions.delete(session_id="sesn_011CZxAbc123Def456")

# Archive a session
client.beta.sessions.archive(session_id="sesn_011CZxAbc123Def456")
```

The snippet shows the two calls side by side for comparison. In the app, the Delete handler calls `client.beta.sessions.delete` and the Archive handler calls `client.beta.sessions.archive`, each with the session ID stored for that trip.